# Dry run on paper: a release-notes task for Claude Managed Agents

Consider this task: "Read `CHANGELOG.md`, pull merged tickets from the tracker's MCP server, and publish a summary with the company's publishing CLI." The request is clear, yet a session that lacks a tool, credential, data mount or piece of context learns of the gap only partway through, then flails and gives up. Reconciling resources beforehand means matching each part of the task to something configured.

| Part of the task | What must be true |
|---|---|
| Starting at all | An agent already exists and its stored `agent_id` is loaded |
| Read the changelog | The file is mounted, and a configured tool can read it |
| Pull tickets | The MCP server is configured and has a vault credential |
| Run the CLI | A configured tool can run it, and its secret is in a vault |
| Publish | The destination host is reachable |

The first row has no exceptions: the agent comes before the session. `agents.create()` runs once during setup, not on each run.

The CLI is not an MCP service, so its token goes into a vault as an `environment_variable` credential. The real value is swapped in at egress, as the request leaves, and the sandbox holds a placeholder. The protection has one gap: a service that sends the secret back exposes it to the sandbox.

The environment decides where the tools run, and so from where the host must be reachable. With `config.type` set to `"cloud"`, the container runs on Anthropic's infrastructure. With `"self_hosted"`, the only alternative, tools execute on the developer's own.